A saved SSH password in Claude Desktop on Windows can outlast the connection that a user removes. Ordinarily the password is deleted along with the connection, but it is kept if the app holds another connection that matches on two fields. Those fields are **SSH host** and **SSH port**, and both must be the same for the password to remain.